**When a Managed Agents session budget can be attached, changed or removed**

The session budget in Claude Managed Agents (beta) is a hard spend cap that can be attached only at session creation. Trying to add one to an existing session that was created without a budget is rejected with a 400 error. A session that does have a budget is more flexible: its cap can be changed or removed at any time. Either action resumes the work that the budget had paused.